An MCP server's name in Claude Code is a label chosen by whoever adds the server, so a hook that tells environments apart by that name can be fooled. A release gate might allow `mcp__deploy-dev__release` freely and demand a change ticket for `mcp__deploy-prod__release`. If managed settings allow any server whose URL matches `https://deploy.example.com/*`, whatever its name, then a server named `deploy-dev` could point at production. The production deployment server should also check the change ticket itself.